**Evidence disappears when the server restarts**

An investigation into misuse of the sample server API key depends on logs that are wiped as soon as self-hosted Claude Managed Agents restarts with the new key. The follow-up work includes revoking unfamiliar environment keys and reviewing agents and vault credentials for changes. To keep the record, write it to `incident.log` beforehand. Docker Compose users run `docker compose logs --no-color > incident.log`. Kubernetes users run:

```bash
kubectl -n cma-server logs -l anthropic.com/role=server --prefix --tail=-1 > incident.log
```